Which kind of authentication was shown to work for calling `list_whiteboards` and `get_a_whiteboard` on Zoom Whiteboard MCP, Zoom's Model Context Protocol server for whiteboards? The partner-built Zoom plugin for Claude answers this in its Whiteboard MCP reference on authentication and identifiers. For those two tools, the path it names as verified and working was user OAuth, with the token holding Whiteboard scopes.